Enterprise Frontier Safeguards (EFS), currently a beta on Claude Platform, carries three limits. First, it serves your organization's internal use only, unless Anthropic approves your company to offer EFS to your customers. Second, it isn't available to an organization that has HIPAA readiness turned on. Third, some Anthropic access programs can't be combined with it, which is why you should tell your Anthropic account team or Anthropic support which programs your organizations use. The Cyber Verification Program is one that you can combine with it.